Watching what Claude does during a task, and looking out for actions that seem suspicious, is a job that falls to the user. It matters because content classifiers, model training and Anthropic's other safety measures don't eliminate prompt injection, the kind of attack where planted instructions try to steer Claude off course. This monitoring is one of the recommended precautions for Cowork, which is agentic and connected to the internet, on Team and Enterprise plans where members choose between separate Chat and Cowork options.